**Checking an organization's tunnels from a shell**

Someone maintaining an existing MCP tunnels integration can list the organization's tunnels from the command line with one curl request. It sends `2026-10-21` as `anthropic-version`, `mcp-tunnels-2026-05-19` as `anthropic-beta`, and a bearer credential in `Authorization`:

```bash
curl https://api.anthropic.com/v1/organizations/tunnels \
    -H "Authorization: Bearer $ANTHROPIC_API_KEY" \
    -H 'anthropic-beta: mcp-tunnels-2026-05-19' \
    -H 'anthropic-version: 2026-10-21'
```

The request reaches List Tunnels in the Anthropic Admin API, an endpoint that is deprecated and slated for removal once its migration window ends. For anything new, the path to use is the Claude API's `/v1/tunnels`.